The knowledge cutoff of a Claude model, meaning the date where its training data ends, limits what the model can be expected to know. Events and information from after that date may be unknown to it. As a result, a model asked about more recent events may not have accurate information. Claude Sonnet 4.6, for instance, was trained on data up until August 2025 and may be unaware of something that happened in December 2025.